On a phone, returning the browser to Claude uses a shorter label than on web and desktop: iPhone and Android show "Hand back" in place of "Hand back to Claude." Getting into the browser on those devices takes a tap on its card in the chat or task, or a tap on "Open." These mobile controls operate the cloud browser, Claude's beta browser on Anthropic's servers, which is gradually arriving on Pro, Max, and Ultra.